A helper program that runs by name in your terminal may not be found when Claude Code runs your organization's launcher script. Directories that a shell profile puts on `PATH` can be missing from the `PATH` the script starts with. Writing the full absolute path of every program the script calls avoids the lookup, and it is one of the rules for launchers set through `CLAUDE_CODE_PROCESS_WRAPPER`. That variable is supported from Claude Code v2.1.208 and is ignored on Windows.